IDs for plugins that Anthropic publishes come from a Claude Tag Bundle, because the Plugins API doesn't list them. Choose a Bundle that should run the plugin in Slack and read its plugins with the Claude Tag API (beta, Claude Enterprise only). Add the plugin to that Bundle in claude.ai, read the list a second time, and the new entry is the ID. You can then use it with other Bundles as well.